**Seeing which workspaces a federation rule has in the Claude API**

Finding out which workspaces belong to a given workload identity federation rule takes a `GET` request to the Claude API, with the rule's ID placed in the path where `{federation_rule_id}` appears:

```http
GET /v1/organizations/federation_rules/{federation_rule_id}/workspaces
```

An Admin API key is not an accepted credential here, so the request needs an OAuth access token scoped to `org:admin`. The endpoint that answers this request is called List Federation Rule Workspaces.